**Checking an internal build dashboard while coding**

Svetlana, a backend developer, has Claude check `builds.internal` from a Code session on her laptop in Claude Desktop on third-party (3P). The built-in browser stops for approval before each action, because the dashboard is on the company's private network.

In Claude Desktop 19.28495.1 or later, a Code session on the device stops asking about such a site in two cases. The first is after the user selects **Allow for this session**. The second is bypass permissions mode.

Both cases depend on the address. It must be a private IPv4 address, a single-label name such as `wiki`, or a name with an ending for local networks, such as `.local`, `.internal`, `.lan`, or `.intranet`. Svetlana's `.internal` dashboard qualifies, so she selects **Allow for this session**. Neither case counts where the configuration key `mcpPersistentAlwaysAllowEnabled` is `false`.